# Questions and Answers: Listing Claude Academy Progress Through the Claude API

**Which request shows how an organization's members are doing in Claude Academy?**

The Claude API provides List Academy Enrollments for this purpose. It uses the GET method on the path `/v1/organizations/academy/enrollments`.

**What does the request list?**

It lists the Academy Enrollments that belong to the members of the organization. An Academy Enrollment shows the progress of a member in a single Claude Academy course, and the list is made up of these per-member, per-course entries.

**How many statuses does the API define for enrollments?**

Four are defined. The type `AcademyEnrollmentStatus` is either `AcademyEnrollmentEnrolledStatus`, `AcademyEnrollmentInProgressStatus`, `AcademyEnrollmentCompletedStatus` or `AcademyEnrollmentWithdrawnStatus`. In plain words, the options are enrolled, in progress, completed and withdrawn.

**Are being enrolled and being in progress the same status?**

They are separate. Enrolled is represented by `AcademyEnrollmentEnrolledStatus` and in progress by `AcademyEnrollmentInProgressStatus`, two distinct variants of the status type.

**Is there a status for withdrawal?**

Yes. `AcademyEnrollmentWithdrawnStatus` is one of the four variants, and it is distinct from `AcademyEnrollmentCompletedStatus`.

**What kinds of actor does the Academy Enrollments reference list?**

Only one kind appears. The type `AcademyEnrollmentActor` is defined as `AcademyEnrollmentUserActor`, and no other variant is listed for it. This differs from the status type, where four alternatives are given.